**When the only token profile is at the baseline's effort**

Sometimes a team running a Claude cost search has token usage only from its baseline's effort level, yet needs to project what a candidate tier would cost at low effort. That profile must first be discounted by the effort ratio measured in round 0, the profiling step run on the old model. The preferred input is a low-effort profile from that same step, multiplied directly by the tier's token prices. Either route yields the effort-matched projection that the cost-plausibility screen compares against its bar.